**Dialogue: two engineers pick a cache lifetime for Claude Sonnet 5.6**

**Mara:** Our recipe planner on the Claude Messages API sends the same 50,000-token prefix three times per session, about 12 minutes apart. Will prompt caching let the later calls reuse it?

**Dev:** Not with the default. An entry lasts 5 minutes, and each use renews it at no added charge, but ours would lapse between calls. The clock also starts when the request starts. A reply that streams for 4 minutes leaves only about a minute afterward.

**Mara:** So the 1-hour duration?

**Dev:** It exists for cases where 5 minutes is too short, though writing costs more. On Sonnet 5.6, base input is $2 per million tokens, a 5-minute write $2.50, a 1-hour write $4, a hit $0.10 and output $10.

**Mara:** Run the prefix cost for three calls.

**Dev:** Uncached, $0.30. Three 5-minute writes, $0.375. One 1-hour write at $0.20 plus two hits at $0.005 each, $0.21.

**Mara:** And on the older Sonnets?

**Dev:** Sonnet 5.5 matches 5.6 exactly. Sonnet 5 differs only in hits, which are $0.20. Sonnet 4.6 charges $3 input, $3.75 and $6 for the two writes, $0.30 for hits and $15 for output.

**Mara:** Last question: how do we switch caching on?

**Dev:** There are two routes. A single top-level `cache_control` field gives automatic caching, which suits a chat whose history grows. Putting `cache_control` on specific content blocks sets explicit breakpoints, for precise control over what gets cached. Our calls share a fixed prefix followed by unrelated questions, so I want the explicit form.